**Only the dispatcher holds our environment key, so how could code in a pod misuse the Claude API?**

It can bring a different credential. Code running in a sandbox of the `cma-sandboxes` Helm chart (self-hosted Claude Managed Agents, beta) can call `api.anthropic.com` with a Developer API key of its own. From there it can use API features that contact other servers, the MCP connector for example, and move data out that way.

The chart doesn't stop this, because its policies govern which hosts a sandbox can reach and not the content sent to them. Prevention has two parts, and both are needed. Place a proxy outside each sandbox that forwards only that session's calls to the API. Then block every other route from the sandbox to the API.